Deferring tool definitions behind tool search (marking extras `defer_loading` so they load only when needed) is a cost lever on the Claude API, and at the scale Anthropic tested it was not a correctness fix. On an earlier Claude model with catalogs of up to 502 tools, the issue-triage agent's accuracy landed in the same range with every definition loaded as with the extras deferred. The model did not call a wrong tool in these runs.